**Q: Flaky test. I define a tool, send no `tool_choice`, and now and then Claude replies in plain text and my code crashes looking for the tool call. Bug?**

No, that is the default at work. A Claude API request without `tool_choice` is treated as if it carried this value:

```json
{"type": "auto"}
```

Under `auto`, Claude decides whether a tool is used, and a response with no call is a legitimate outcome. Code that depends on a call has to confirm that one came back, meaning `stop_reason` is `tool_use` and there is a `tool_use` block to read, and retry the request if it didn't. Stating the expectation in the prompt, for example "Use the get_weather tool to answer", tells Claude what you want, but keep the check in place regardless.